**What happens in Claude Code when a plugin is turned on in claude.ai**

Turning a plugin on for members' claude.ai accounts also affects Claude Code. The switch lives on the plugins page within claude.ai's **Organization settings**, where an administrator enables plugins for the accounts of the organization's members. A plugin enabled there carries over to Claude Code, and Claude Code's term for a plugin that arrives this way is a synced plugin.